An app that wants an answer after a safety classifier stops a Claude stream can continue on a different model, whose events are added to the open stream. When the retry happens within the API, the feature is called server-side fallback. When the SDK performs the retry, it is client-side fallback. On Claude Haiku 5.5 only the client-side option exists, and it covers only some streamed refusals.